**What `mcp-tunnels-2026-06-22` is for**

The value `mcp-tunnels-2026-06-22`, sent in the `anthropic-beta` request header, is what the Claude API requires for calls to its Tunnels API. Listing tunnels with `GET /v1/tunnels` is one such call. Anyone sending this header is working with a research preview: changes to the Tunnels API can be made with no deprecation period beforehand.